The identity provider and the client are the two Keycloak objects that represent a self-hosted Claude Managed Agents deployment in a realm. The provider is of type **JWT Authorization Grant** and is added with the deployment's issuer URL. Its **Use JWKS URL** switch is off, and the key set is pasted into **Validating public key**. The client allows that provider, and its ID has to be something other than the deployment's issuer URL.